Developers who want to turn thinking off or give it a token budget on Claude Opus 5.5, Claude Opus 5.6 or Claude Sonnet 5.6 can do neither. Whatever the effort level, `thinking: {type: "disabled"}` and `thinking: {type: "enabled", budget_tokens: N}` each draw a 400 saying that `"thinking.type.disabled"` or `"thinking.type.enabled"` is not supported for this model. For the two 5.6 models this holds on Amazon Bedrock as well, and `thinking: {type: "between_tools"}` fails on them too. The available control is a lower `output_config.effort`, sent with no `thinking` field:

```json
{"model": "claude-opus-5-6", "output_config": {"effort": "low"}}
```